**Why an exported variable is still set on the next call**

An environment variable exported by one of Claude's shell commands is still defined when the following command runs. A change of working directory also holds, and a script written to disk earlier is there to execute. This continuity comes from the developer's application, which keeps one bash process running across tool calls instead of launching a new shell for each command. That long-lived process is the persistent session behind the Claude API bash tool, `bash_20250124`.